**Answering a desktop action, whatever its outcome**

After your application runs a desktop action for Claude, its reply links back to the call through `block.id` and repeats the toolset's name. That holds for failures just as for successes. The payload varies: plain text suits a click or an error message, and a list of content blocks suits a screen capture.

```python
def answer(block, content):
    # content: a string, or a list of content blocks
    return {
        "type": "tool_result",
        "tool_use_id": block.id,
        "toolset_name": "computer",
        "content": content,
    }
```

This Python helper builds the `tool_result` format used by `computer_toolset_20260801`, the Claude API's computer use toolset. Failed actions add `"is_error": True`.